**Tool use combined with thinking: the application's part**

Thinking with tool use means that Claude's reasoning feature operates inside a tool loop, the series of Claude API requests in which Claude calls tools and the application continues the exchange. The application's job in that loop includes sending thinking blocks, the response blocks tied to Claude's reasoning, back to the API. Each request in the loop has its own `max_tokens`, a hard limit on thinking and text together, and a value set too low cuts off the answer. Thinking is stable on the Claude API, Amazon Bedrock, Claude Platform on AWS, Claude Models on Google Cloud and Microsoft Foundry.